**How do I stop contractors from choosing Admin when they sign in to the Claude Console on Claude Platform on AWS?**

Use an IAM condition. Sign-in requires the `aws-external-anthropic:AssumeConsole` permission, and the sign-in page offers two roles, **Admin** and **Developer**. The condition key `aws-external-anthropic:Capability` takes the value `admin` or `developer`. For the contractors' principal, allow `AssumeConsole` only in an IAM statement that has a condition on that key, with the value `developer`.

The word "only" matters. Any other statement that allows `AssumeConsole` allows both roles, and a wildcard such as `aws-external-anthropic:*` counts as one. Review the contractors' policies for broader statements like that, because a single one lets them select Admin.